A senior reviewer has a draft company report on her desk and needs a yardstick for deciding whether it is good enough to sign off.

The draft came from the initiating-coverage skill in Anthropic's financial-services repository, which sets six quality standards modeled on leading investment banks (JPMorgan, Goldman Sachs, Morgan Stanley). Outputs should be comprehensive, meeting all minimum requirements. They should be detailed, with specific data and examples instead of generic statements, and quantified, leading with numbers and metrics. They should be cited, with proper sources as clickable hyperlinks. They should be professional, with institutional-quality formatting, and accurate, with all numbers verified and cross-checked. She can go through the draft against those six points. The repository's README adds that such work is drafted for review by a qualified professional and that users are responsible for verifying outputs.